**Q: Before I bind anything to a workspace, can I test that Anthropic can actually reach my AWS KMS key from Claude Platform?**

Yes, and it's a regular step of setting up customer-managed encryption keys (CMEK). Open the Data retention page in the Claude Console, find your key in the **Encryption keys** list, and click **Verify** beside it. A passing check displays **Connected**. A failing one displays **Connection failed**, and you should troubleshoot before going further. Removing the `kms:EncryptionContext:anthropic:org_uuid` condition from the key policy is one way to make verification fail.

Expect some noise in AWS: every check of the key in Claude adds four access-denied errors to CloudTrail. Those errors are expected, and you can filter them out.